**Troubleshooting Claude Tag: Claude didn't use what I gave it**

These entries cover Claude Tag, which is Claude working in Slack channels and DMs.

*Claude says it can't reach a link I pasted.* A link such as a Google Doc or a webpage is readable under either of two conditions. The first is that your admin allowed that site for the channel. The second applies to a file behind your own login: you have allowed Claude to use your connectors, meaning your own claude.ai connectors. When neither holds, Claude tells you that it can't reach the link. The fastest test for a particular channel is to ask:

```text
@Claude can you read the doc I just linked?
```

You get a yes or "that site isn't allowed here."

*Claude knows nothing about the content of our canvas.* This is expected, because Claude Tag cannot read a Slack canvas.

*The reply ignores the image or PDF I attached.* Check the file size. An image over about 3.75 MB or a PDF over 5 MB can't be read, and in that case Claude answers from the rest of the message. Resize the image, split the PDF into smaller files, or paste the text, then send it again.

*The session seems stuck.* A quiet thread under the working indicator means that Claude is working, and long tasks can take a minute or more before the first reply. For a session that really is stuck, use a command. Commands are exact words starting with `!` that run a fixed action, and the one for this case is:

```text
!restart
```